Seeing what a Claude agent receives from retrieval does not require running the agent. In the Claude Cookbook's Python notebook of March 14, 2024 on RAG (retrieval-augmented generation) agents with LangChain v1, a question about Llama 2 printed unprocessed paper passages, including benchmark tables and a Llama 2 model card excerpt. That output came from `arxiv_search`, a Pinecone search function wrapped with LangChain's `@tool` decorator (langchain 0.1.11), invoked just as the agent invokes it, through the `run` method:

```python
arxiv_search.run(tool_input={"query": "can you tell me about llama 2?"})
```